# Worked example: connecting the Claude Code extension for VS Code to Microsoft Foundry

Priya's company provides Claude through Microsoft Foundry. Claude Code talks directly to Anthropic's API by default, so she has to point the VS Code extension at the provider. The same three steps apply to Amazon Bedrock and Google Cloud's Agent Platform.

**Step 1: turn off the sign-in screen.** She searches VS Code's settings for `claudeCode.disableLoginPrompt` and checks the box labeled **Disable Login Prompt**. The link `vscode://settings/claudeCode.disableLoginPrompt` opens the same setting.

**Step 2: set up the provider.** She follows the Claude Code guide for Microsoft Foundry, which gives her the environment variables to use.

**Step 3: save the variables.** They belong in the `env` block of `~/.claude/settings.json`. One of them is `CLAUDE_CODE_USE_FOUNDRY`, shown here with a placeholder in place of its value:

```json
{
  "env": {
    "CLAUDE_CODE_USE_FOUNDRY": "<value from the Foundry guide>"
  }
}
```

The guide's other variables go in the same block. Stored in this file, they reach both the extension and the Claude Code CLI.

**What Priya notices afterward.** She has no plan usage bars, no voice dictation, and no way to resume cloud sessions. Those features need a claude.ai account, and features of that kind aren't available on a third-party provider.

The menu that opens when she types `/` in the chat panel's prompt box is also shorter. With an Anthropic account it includes **Status**, **Switch account**, and **Sign out**. On Foundry there is no **Sign out** entry, and in most cases no **Switch account** entry either.